**Q: So with Claude Code, a paper replication is completely finished the day you hand it over?**

Not quite. What Anthropic's guide "The AI Investment Firm" says arrives the same day is a first pass. According to the guide, quantitative researchers used to put off replicating papers until they had bandwidth to take the work on. With Claude Code, they receive a first pass the same day they hand over the paper. In the workflow the guide describes, Claude Code takes the paper as a PDF, reconstructs its methodology against internal data, tries to reproduce the result, runs out-of-sample and robustness checks, and writes a verdict with the code ready for review.